**Worked example: one customer email through Henji**

Henji ("reply") is the agent in Shahboz Ibragimov's Nakama fleet that scans his inbox hourly and drafts replies. This walkthrough follows a hypothetical email through the Claude Managed Agents setup that the Anthropic Japan sales representative described on October 16, 2026.

Suppose a customer writes with a product question. Henji reaches the inbox through a managed vault, which protects logins for outside services such as OAuth access and refresh tokens, API keys and personal access tokens. Its deployment uses only the vaults its job needs, and Henji never sees the credentials. Ibragimov can revoke the access in one step.

Drafting starts on Sonnet, the smaller model. Henji needs as much judgment as the triage agent Sabaki, which ran on Opus, but it runs more often than any other agent, so Opus on every run would be the most expensive option. If Henji meets a decision it cannot make alone, the advisor strategy applies and it asks Opus for advice. Opus reads Henji's work so far and sends back a plan, a correction or a stop signal, and Henji then completes the draft for review.

That draft arrives with a short summary at the top. Ibragimov reads the summary instead of tracing the whole thread, then confirms, revises and sends. Had the email been a pricing question, an ambiguous ask or one from a sensitive account, the written rulebook defining each agent's lane would route it to him.

Suppose the item also requires working out an upgrade path. The agent does not wait. It posts the item to the Nakama's Slack channel and tags Claude Tag, Claude acting as a workspace member, which reads the thread, checks the applicable rules and terms, lays out options, drafts what is needed and tags him for review or sign-off.